Once `POST /v1/agents` has returned an ID for an agent that declares an MCP server, you can start a Claude Managed Agents session for it. The order matters: the agent comes first and the session follows. The shortest way to point the session at the agent is to pass the ID alone as a string, `"agent_abc123"`, in the `agent` field. Managed Agents is in beta, hence the last header.

```bash
curl -X POST https://api.anthropic.com/v1/sessions \
  -H "Content-Type: application/json" \
  -H "x-api-key: $ANTHROPIC_API_KEY" \
  -H "anthropic-version: 2026-10-21" \
  -H "anthropic-beta: managed-agents-2026-04-01" \
  -d '{"agent": "agent_abc123", "environment_id": "env_abc123", "async_tools": {"type": "enabled"}, "vault_ids": ["vlt_abc123"]}'
```